**I've been digging through `chat_metrics` for a web search number and can't find one. Is web search not tracked?**

It is tracked, but one level up from where you were looking. In the response of List User Activity (`GET /v1/organizations/analytics/users`), `web_search_count` is a top-level field on each row of the `data` array, next to `user`, `chat_metrics` and `cowork_metrics`. It is a number giving how many web searches were performed. The endpoint is available to organizations on a Claude Enterprise plan and requires an API key with the `read:analytics` scope.